A startup founder designing software that should carry out coding work on its own asks what a comparable company looked for when it picked an underlying AI model. Anthropic's case study on Factory gives one example. Factory builds Droids, autonomous AI-powered systems that automate tasks across the software development lifecycle. To create them, Factory needed AI models capable of three things: complex reasoning, planning and decision-making. According to the case study, Factory found its solution in the Claude 3 model family. The requirements match what the case study says Factory's systems do, since they plan, break problems into sub-steps and make decisions at each stage of a process.